When the **Sign-up with Claude** column in the Claude Console changes to **Live**, the rollout of sign-up from your connector (Signing in with Claude beta) has begun. Your users get the **Continue with Claude** dialog box within about 2 hours. Run a test from your listing as soon as the dialog box appears. To reverse the launch, contact Anthropic support, which handles turning the dialog box off, and expect that change to take about 2 hours as well.